After enabling thinking on Claude Sonnet 4.6 from OpenAI SDK code, a developer might inspect the response and find no thinking in it. That absence is expected: Anthropic's OpenAI SDK compatibility layer leaves Claude's thinking out of what it sends back. The option that exposes a condensed account of it is summarized thinking, which is available from the native Claude API.